# Decision Guide: When to Add XML Tags to a Prompt for Claude

XML tags are paired labels, such as `<docs>` and `</docs>`, placed around a portion of a prompt. The questions below help in judging how much a given prompt for Claude stands to gain from them.

**Does the prompt include a large amount of context or data?**
Tags are most useful in this case. A prompt with a lot of content can sometimes leave Claude struggling to work out which pieces of text go together or what a section represents. Tags add structure and clarity simply, especially when the data is interpolated, that is, inserted into a template from a variable.

**Does the prompt mix several kinds of content?**
Complex prompts that combine instructions, data, examples and other content types are where tags prove particularly valuable. They help Claude parse each type, and they improve its grasp of how the different parts of the prompt relate to one another.

**Is the interpolated content small?**
Size is not a requirement. A prompt that generates meal plans may insert only a few facts about an athlete, and grouping those facts in one tagged block can still make the prompt clearer.

| Prompt contents | Value of XML tags | Example tags |
|---|---|---|
| Large amounts of context or data | Most useful | `<sales_records>` |
| Instructions mixed with data, examples and other content | Particularly valuable | `<my_code>`, `<docs>` |
| A few interpolated values | Can still improve clarity | `<athlete_information>` |